Before any Helm command, a Kubernetes install of Claude Managed Agents sandboxes needs two things from Anthropic's side: a self-hosted environment and an environment key for it. The key is issued by the Console. The environment comes from the `ant` command-line tool, given a config whose type is `self_hosted`:

```sh
ant beta:environments create --config 'type: self_hosted'
```

One Helm release of `cma-sandboxes` then holds the sandboxes of that one environment.